A backend developer opens the files of Anthropic's Engineering plugin, from the knowledge-work-plugins repository on GitHub, and finds odd words with two tildes in front where she expected product names. She wonders whether something failed to fill in.

Nothing is broken. The Engineering plugin's files use the form `~~category` as a placeholder, and it stands for whatever tool the user has connected in that category. Take this one:

```
~~source control
```

It might mean GitHub, GitLab, or any other version control system that has an MCP server, the kind of connector the plugin works with. If her team connects GitLab, then `~~source control` refers to GitLab for her. A colleague at another company who connects GitHub reads the same plugin file, and for him the same placeholder refers to GitHub.